**Putting the user's text into a Claude request in C#**

To say "Hello, Claude" through the Anthropic SDK for C#, the text has to become an entry in the request's `Messages` list. That list is a property of `MessageCreateParams`, the request object for the Claude API. Passing the string to the constructor of `UserMessageParam` produces the entry:

```csharp
using Anthropic;
using Anthropic.Models.Messages;

MessageCreateParams parameters = new()
{
    MaxTokens = 1024,
    Messages = [new UserMessageParam("Hello, Claude")],
    Model = Model.ClaudeOpus5_6,
};
```